Kwame has defined two async callbacks in his Python agent script, `validate_bash_command` to check shell commands and `log_tool_use` to print tool names. Neither one ever runs, because nothing connects them to the agent.

The Python Agent SDK registers such callbacks, called hooks, through the `hooks` option of `ClaudeAgentOptions`. The option is a dict that maps event names to lists of `HookMatcher` objects, and the finished options go to `query()`:

```python
import asyncio
from claude_agent_sdk import query, ClaudeAgentOptions, HookMatcher

options = ClaudeAgentOptions(
    hooks={
        "PreToolUse": [
            HookMatcher(matcher="Bash", hooks=[validate_bash_command], timeout=120),
            HookMatcher(hooks=[log_tool_use]),
        ],
        "PostToolUse": [HookMatcher(hooks=[log_tool_use])],
    }
)

async def main():
    async for message in query(prompt="Analyze this codebase", options=options):
        print(message)

asyncio.run(main())
```

One event can hold several matchers, as `"PreToolUse"` does here, and one function can appear under several events, as `log_tool_use` does. Both functions must be defined before `options` is built.